When a Claude Team or Enterprise owner wants every member to receive a plugin automatically, the remaining question is whether members may opt out. To let people switch the plugin off if they choose, the owner picks "Installed by default" in the organization's plugin marketplace. To install it for all members with no ability to disable or remove it, the right preference is "Required."